A custom-named deployment in Microsoft Foundry is ignored by Claude for Outlook on Foundry direct, the path where the add-in calls the Foundry resource directly. Listing the name in the `available_models` key of the manifest or bootstrap response doesn't change that. A deployment's name can't be changed in Foundry, so the IT team creates a new deployment of a supported model under its default name, such as `claude-opus-4-8`.